**What Claude sees when Claude Code Action runs**

"This is the most important part of the action — it's what Claude sees," says the anthropics/claude-code-action CLAUDE.md about prompt construction. In agent mode, which runs tasks from the `prompt` input, the user's prompt is written directly, and `prepareAgentMode()` in `src/modes/agent/` is the prepare function. Tag mode, used for `@claude` mentions, assembles a prompt holding the issue/PR body, comments, diff and CI status. GitHub data comes from `src/github/data/fetcher.ts`, becomes markdown in `src/github/data/formatter.ts`, and goes to a temp file through `createPrompt()`. The function driving those steps is `prepareTagMode()` in `src/modes/tag/`.